An energy-monitoring startup sells its diagnostics agent to customers on several clouds, and it wants the same live status notes everywhere it deploys. The question is where Claude can supply them.

Those notes are thinking progress updates, requested with `display: "updates"` under the beta `thinking-display-updates-2026-08-18`. The beta is available on every one of these platforms:

- Claude API
- Amazon Bedrock
- Amazon Bedrock (bedrock-runtime)
- Claude Platform on AWS
- Claude Models on Google Cloud (Anthropic managed)
- Claude Models on Google Cloud (Google managed)
- Microsoft Foundry

One platform carries a special instruction. On Amazon Bedrock's bedrock-runtime, the beta name goes in the `anthropic_beta` array of the request body:

```json
{"anthropic_beta": ["thinking-display-updates-2026-08-18"]}
```

The status is beta on all seven, and each deployment also needs a supported model, such as `claude-opus-5-6` or `claude-sonnet-5-6`.